**Code review: a generic cleanup helper for the Claude Admin API (Python)**

The change under review tries to remove any Admin API object with one method name. `client` is a default Python SDK client.

```python
org = client.beta.organization
RESOURCES = {
    "member": org.users,
    "workspace_member": org.workspaces.members,
    "invite": org.invites,
    "service_account": org.service_accounts,
    "federation_rule": org.federation.rules,
}

def remover(kind):
    return RESOURCES[kind].delete   # assumes one verb everywhere
```

**What is right.** The accessors are mapped correctly. Organization members are `users` (`/v1/organizations/users`, with `list`, `update` and `remove`), and workspace members are `workspaces.members` (`/v1/organizations/workspaces/{id}/members`, which has those methods and `add`). Invites deserve their own entry too, since `/v1/organizations/invites` is a resource apart from members, with `create`, `list` and `delete`.

**Blocking: the verb.** Of the five entries, only invites list `delete`. Both kinds of member use `remove`. Service accounts, federation issuers, federation rules and workspaces use `archive`. Store the method per resource:

```python
REMOVERS = {
    "member": org.users.remove,
    "workspace_member": org.workspaces.members.remove,
    "invite": org.invites.delete,
    "workspace": org.workspaces.archive,
    "service_account": org.service_accounts.archive,
    "federation_issuer": org.federation.issuers.archive,
    "federation_rule": org.federation.rules.archive,
}
```

**Blocking: the credential.** The pull request description says that the helper runs with an Admin API key. The last three entries will not work that way. `service_accounts`, `federation.issuers` and `federation.rules` share the methods `create`, `list` and `archive`, and all three accessors require an `org:admin` OAuth bearer token instead of an API key. Supply the token through `ANTHROPIC_AUTH_TOKEN` and make sure that `ANTHROPIC_API_KEY` is unset, because the SDK uses the key when both are present.